**`anthropic>=1,<2` and equivalent pins**

`anthropic>=1,<2` is the range form of the requirement for the 1.x line of the Claude API's Python SDK. A project keeps whichever pin style it already uses:

```text
range:               anthropic>=1,<2
compatible release:  anthropic~=1.0
Poetry:              ^1.0
exact pin:           anthropic==<latest 1.x>
```

In the last form, `<latest 1.x>` stands for the newest published 1.x version. Once the requirement is rewritten, the lockfile is regenerated with the tool the project already relies on: `uv lock`, `poetry lock`, `pip-compile` or `pipenv lock`.